**Reading pre-compaction messages without fullscreen**

After a Claude Code conversation has been compacted, you might need to look back at what was said earlier. Since version 2.1.361, released on January 6, 2027, this has been possible when you are not in fullscreen. The route takes two steps: bring up the transcript with ctrl+o, and once it is showing, hit the `o` key.